An invite to a shared Claude chat on claude.ai can go to an email address that has no Claude account yet. The invite email takes that person to sign up, with the invited address already filled in. A free account is enough for viewing, and once sign-up is finished they land on the shared chat. The account has to use the exact email that was invited. Signing in with Google or Apple under a different email produces the message "You need access."